Reviewing a colleague's script, Oluwaseun notices that it fetches the company's plugin collections without any beta header. He is a backend developer at a publisher on Claude Enterprise and wonders whether a line went missing.

Nothing is missing. For List Plugin Marketplaces in the Claude API, the header `anthropic-beta: ce-plugins-2026-09-01` is accepted but not required. The rule to check is a different one: a request that leaves out the beta header must send `anthropic-version`. The script does so:

```bash
curl https://api.anthropic.com/v1/organizations/plugin_marketplaces \
    -H 'anthropic-version: 2026-10-21' \
    -H "Authorization: Bearer $ANTHROPIC_API_KEY"
```

This request sets `anthropic-version: 2026-10-21` and omits the beta header, so Oluwaseun can approve it, while dropping the version line as well would break the rule. The endpoint belongs to the Plugins API, which only Claude Enterprise organizations can use. Claude Platform (Claude Console) organizations and those with HIPAA readiness enabled are excluded.